**Claude Haiku 5.5 as the first candidate for bulk work**

Claude Haiku 5.5 is the model to try first when work is high in volume and its outputs can be checked. Among the newest models Anthropic measured for cost and intelligence, it is lowest in both cost and capability. Claude Sonnet 5.5 comes next, then Claude Opus 5.5, and then Claude Fable 5.2, which is the frontier model.